**Q: My plugin works fully in my terminal, but half of it seems missing in claude.ai. Is the install broken?**

Probably not. One Claude plugin folder can be installed everywhere you use Claude, but three surfaces each load their own subset of it. Chat means conversations in claude.ai on the web, in the Claude desktop app, and in the mobile apps. Cowork means Cowork tasks in the desktop app. Claude Code means the terminal, the IDE extensions, and the desktop app's Code tab. A plugin can therefore look complete on one and partial on another.

Unsupported components fall into two classes. An ignored component is skipped on that surface. A component that can't be installed makes that surface refuse the entire plugin.